Inspecting a response from Claude in Microsoft Foundry will not reveal the token limit, how many tokens remain, or when the allowance resets. Azure's monitoring tools are the way to manage rate limiting on this platform. The missing values are the ones carried by Anthropic's standard rate limit headers: the `-limit`, `-remaining` and `-reset` variants of `anthropic-ratelimit-tokens`, `anthropic-ratelimit-input-tokens` and `anthropic-ratelimit-output-tokens`, none of which Foundry includes.